`async for work in client.beta.environments.work.poller(...)` iterates the work queue of a Claude Managed Agents self-hosted environment in the Python SDK, yielding each claimed item. The loop body awaits a worker that services the item inside `/workspace`:

```python
async for work in client.beta.environments.work.poller(
    environment_id=environment_id,
    environment_key=environment_key,
    block_ms=None,
    reclaim_older_than_ms=2000,
    drain=True,
    auto_stop=False,
):
    await client.beta.environments.work.worker(workdir="/workspace").handle_item(
        work_id=work.id,
        environment_id=environment_id,
        session_id=work.data.id,
        environment_key=environment_key,
        work_secret=work.secret,
    )
```

Here `client` is an `anthropic.AsyncAnthropic` instance, and the poller options are those for webhook-driven wake.